The token exchange endpoint, `POST /v1/oauth/token`, handles the runtime step of Workload Identity Federation (WIF) for the Claude API. An Azure workload that is federated with Anthropic sends it a token issued by Microsoft Entra ID. What comes back is an Anthropic access token of the form `sk-ant-oat01-...`, which is short-lived. The workload then uses that access token when it calls Claude.